**Changing a memory's text, location, or both**

A memory kept in a Claude Managed Agents memory store (beta storage that outlasts individual sessions) may need new wording, a new location, or the two at once. One operation covers all three cases: identify the memory by ID and send `content`, `path`, or both. That operation is update, reached at `POST /v1/memory_stores/{memory_store_id}/memories/{memory_id}` and named `client.beta.memory_stores.memories.update()` in Python. A text-only edit to `mem` in `store` passes just `content`:

```python
client.beta.memory_stores.memories.update(
    memory_id=mem.id,
    memory_store_id=store.id,
    content="Always use tabs, not spaces.",
)
```